The "Unreal Common Issues" guide is a troubleshooting page inside the Zoom partner-built plugin in Anthropic's `anthropics/knowledge-work-plugins` GitHub repository. It sits at `partner-built/zoom-plugin/skills/meeting-sdk/unreal/troubleshooting/common-issues.md` and addresses the Zoom Meeting SDK on Unreal. Four problem areas make up the guide: wrapper method mismatch, join/start behavior not matching expectations, version mismatch issues, and packaging contradictions. The Zoom plugin itself is a Claude plugin for planning, building, and debugging Zoom integrations.